**Which property marks a desktop session as finished?**

*I'm new here and planned to export a Cowork transcript once its session reports "completed".*

No such marker exists. Local sessions in the Compliance API (Claude Enterprise sessions on users' machines, including Cowork in Claude Desktop) have no server-side lifecycle status, so the object contains no `status` field. It does contain `updated_at`, the time of the session's last call.

Think of a local session as a series of captured inference calls, meaning the Claude API requests the client made during the conversation. Retention decides what is visible, and it is applied call by call instead of to the session as one unit. Older calls in a long session can expire while newer ones are still retained.